**Drifting conventions and stale instruction files**

Stale instructions, conventions that drift, and a root file without an owner are signs that layered CLAUDE.md files have stopped scaling in a Claude Code repository. Individual developers working in their own areas are usually not the ones to solve it; the team responsible for the repository's Claude Code setup is. That team centralizes conventions by relocating them, along with reference content, from always-loaded files to three on-demand mechanisms, namely MCP servers, plugins, and skills.